**How do I justify to a skeptical colleague a tuning round that bundled twelve additions? She says it's unscientific.**

One change per round is the normal rule when hill-climbing a Claude-powered app on an eval, so her instinct is sound. A breadth pass, which applies minimal coverage for many uncovered dimensions at once, breaks it deliberately for three reasons.

First, the dimensions are independent of each other. Second, the round asks about coverage, not attribution: you want the gaps filled and don't need to know which addition earned which point. Third, no single addition would move the score enough to measure on its own. The argument holds only for the long-tail case, where categorization shows a dozen dimensions with at most 2 failures each and no existing coverage.